Roughly 55 percent is the share of users on one plan of Sourcegraph's AI coding assistant who changed their default model to the new Claude 3 models during the month after the launch. Anthropic's case study on Sourcegraph reported the figure as something Sourcegraph observed, and the users it counted were those on Cody Pro.